A reconciliation analyst is staring at one row where two sets of books disagree. He knows there is a gap, but his manager wants to know where it came from, down to the original entry.

In reconciliation, such a mismatch is called a break. The Fund Admin plugin for Claude includes a skill named `break-trace` for finding a break's root cause in its source transaction or posting. It starts at the break row and follows the audit trail backward to the originating entry on each side of the reconciliation. It then states what differs between those two entries and why. Because it checks both sides, the analyst gets an explanation tied to specific originating entries, which is what his manager asked for, instead of only the size of the difference.